Airport kiosks reach the Claude API through an adapter written to give several providers one format. It gathers all instructions at the top of the request, and it removes the tool list when a kiosk asks for a plain answer. Conversations lose their earlier reasoning after either step.

Both steps rewrite what Claude's preserved-thinking check compares. Moving a mid-conversation `role: "system"` message into the top-level `system` field invalidates every `thinking` block in the conversation, so the adapter should leave the message where the caller put it.

To turn tool use off, a gateway or library should keep `tools` in the request and set:

```json
"tool_choice": {"type": "none"}
```

Changing `tool_choice` is safe because it is not part of the compared prefix today. Deleting `tools` is never the way to disable tool use.